The PubMed connection is the required context for Claude Academy's "Plan your literature review" workflow. Once PubMed is connected, Claude can search the full PubMed database, so it is not limited to the papers that the user already has. This connection needs to be in place for requests such as asking Claude to find the most relevant papers from the last 5 years on a research topic and turn them into a reading guide.